**`destructiveHint` on `always_ask` tools (TypeScript Agent SDK)**

`destructiveHint` is a tool annotation whose default under the `ToolAnnotations` type is listed as `true`. For calls to an in-process MCP tool marked `always_ask`, however, Claude Code reads an unset `destructiveHint` as `false`. Set it to `true` explicitly in `auto` and `plan` mode so that the calls reach the `canUseTool` callback instead of the auto mode classifier:

```typescript
{ annotations: { destructiveHint: true } }
```

The `always_ask` policy requires Agent SDK v0.3.301 or later and Claude Code v2.1.301 or later.